# Code review: a cleanup script for Claude Desktop SSH hosts

A team preinstalls the remote server and Claude Code on Linux hosts for Claude Desktop SSH remote sessions, and it is rolling out the managed key `sshHostProgramsPreinstalled`. An administrator proposes this script, to run as root right after the pilot device updates. `OLD_VERSION_PATH` is the team's own variable for an old version under `/usr/libexec/claude-desktop-ssh`.

```bash
rm -rf "$OLD_VERSION_PATH"
rm -rf /home/*/.claude/remote/srv /home/*/.claude/remote/ccd-cli
```

**Line 1: too early.** One updated pilot device isn't enough. Old preinstalled versions have to stay until every device has updated and nothing runs from the old files.

**Line 1: no check for running processes.** Before deleting, list the processes that still run from the folder. This command is run as root on the host:

```bash
ls -l /proc/[0-9]*/exe 2>/dev/null | grep /usr/libexec/claude-desktop-ssh/
```

If the output names a file in the old version, keep that version for now.

**Line 2: wrong account.** These folders hold the copies that Claude Desktop uploaded before the key was on. Root must not delete them. Each SSH user removes their own `~/.claude/remote/srv/` and `~/.claude/remote/ccd-cli/` copies.

**Line 2: missing preconditions.** Even the users should hold off until all devices that connect to the host have `sshHostProgramsPreinstalled` on and no work is still running from those copies. The rollout is unfinished, so the first condition fails today.

**Verdict.** Changes requested. Delete line 2 and replace it with a message to users, sent once its conditions hold. Gate line 1 on the device updates and the process listing.